`AddTools()` and `RemoveTools()` are the C# and Go helpers that change the available tools on a Claude SDK tool runner (beta) while its loop runs. TypeScript and PHP name them `addTools()` and `removeTools()`, Java uses the singular `addTool()` and `removeTool()`, and the snake-case forms are `add_tools()` and `remove_tools()`. The model must support mid-conversation system messages and tool changes. The runner must be created with the `inline-tools-2026-09-15` beta, on a platform that accepts it.